**Recording a launch recipe for a Claude Code project**

Rather than have Claude Code work out how to start your app every time, you can record the steps once. The recipe holds the install commands, env vars and launch script that succeeded from a clean environment, and it is committed as a per-project skill in `.claude/skills/run-<name>/`. The app-launching skills `/run` and `/verify`, along with any other agent in the repo, then follow it. The bundled skill that produces it is `/run-skill-generator`; one run per project is needed, repeated whenever building or launching changes.